**Q: How do I sign in to the MCP Registry with my GitHub account before publishing?**

Start the login from the `mcp-publisher` CLI:

```bash
mcp-publisher login github
```

The terminal prints a link and a code, then shows "Waiting for authorization...". Open `https://github.com/login/device`, follow the prompts, type in the code from your terminal (it looks like `ABCD-1234`), and authorize the application. Back in the terminal, success looks like this:

```text
Successfully authenticated!
✓ Successfully logged in
```

GitHub is one of several authentication methods supported by the MCP Registry, which is in preview. With GitHub authentication, your server name must start with `io.github.your-username/`. If you later see "Invalid or expired Registry JWT token", run `mcp-publisher login github` again.